# Worked example: tiered user caps for a Claude Enterprise rollout

An admin is preparing Claude Enterprise for a company of marketers, support staff and engineers. Usage will vary widely by role, which is the case that user-level spend caps are for: they limit consumption on individual accounts.

**Before rollout.** The admin defines three tiers by role type: light, standard and power. Support staff start in light, marketers in standard and engineers in power. The starting amounts are conservative, on the reasoning that approving a request for more is easier than having a conversation about an overage.

**Power users.** Engineers, data scientists and researchers can have higher or uncapped individual limits. The admin offsets that freedom by making sure they match the Claude model to the task, since model choice has a direct and significant effect on spend.

**Guidance sent to users.**

- Use Claude Haiku, which has Low token intensity, for simple lookups, summaries, fast responses and high-volume, lightweight automation.
- Use Claude Sonnet, which has Moderate token intensity, as a fast option for lighter everyday tasks, writing, analysis and Q&A. It can also be the default for a group doing high-volume, simpler work.
- Pay attention to effort level, the amount of thinking Claude applies to each response. Higher levels consume more tokens, so keep Max effort for the most demanding tasks and lower it for routine ones.

**Each month.** The admin opens Time at limit on the Usage page to see how often members are reaching their limits. Two support agents show almost no consumption, so the admin follows up, because they may not be activated yet.